**Explaining why a variant was not generated**

A design variant that failed to regenerate or was skipped needs a stated reason. The claude-for-manufacturing variant manifest asks for that explanation on any row whose outcome is not `generated`, which covers `regeneration_failed`, `skipped`, `hand_authored` and `reused_existing`. The outcome itself goes in the row's `status` field, limited to those five values, and the explanation goes in `status_detail`. On a `generated` row the explanation is not required and can be null:

```yaml
status: generated
status_detail: null
```